`defer_loading: true` on a Claude API tool definition holds the tool back until tool search surfaces it, and doing so preserves the prompt cache. When tool search loads a deferred tool partway through a conversation, an existing cache entry stays valid. Breakpoints set with `cache_control` belong on tools that are not deferred; a single tool can't carry both `defer_loading: true` and `cache_control`.